An auction house needs a lot description within two minutes of the request, or the auctioneer reads the fallback text. Its Python script polls a Claude Managed Agents session (one run of an agent) over raw HTTP and counts on the HTTP library's timeout to stop in time.

Timeouts in `requests` and `httpx` don't cap total time. They are per-chunk read timeouts that reset with every byte. A hard wall-clock deadline has to be tracked with `time.monotonic()` at the loop level, with an explicit exit:

```python
import time

deadline = time.monotonic() + 120
while True:
    if time.monotonic() >= deadline:
        raise TimeoutError("use the fallback text")
    events = poll(session_id)  # own helper: GET /v1/sessions/{id}/events
    if description_ready(events):  # own check
        break
    time.sleep(1)
```

Where possible, prefer the SDK's `sessions.events.stream()` or `sessions.events.list()` over hand-rolled HTTP.